A construction site assistant on `claude-opus-5-5` discusses floor plans that are passed in by link and uses tools from an MCP server. Its developer has compared `system`, `tools`, and `messages` across requests and found them identical, yet the Claude API keeps returning `input_transformations` entries with reason `prefix_binding_mismatch` under the beta header `thinking-binding-controls-2026-08-01`.

That reason says the content before a thinking block isn't what the block recorded. When the comparison turns up nothing, three causes are worth checking:

- An image or document URL whose content changed. An architect uploading a revised plan to the same link would fit.
- An MCP server whose tool list changed, which pinning the server's tool list addresses.
- A thinking block that was left out, moved, or put back in the history.

For this app, the plan links and the MCP server are the first suspects.